**Settings precedence for Claude Code permission rules**

Settings precedence in Claude Code starts from a default of combination. Permission rules from every settings level, along with those passed as command line arguments, are combined. The exception is allow rules that wait for workspace trust, such as `permissions.allow` rules in a project's `.claude/settings.json`, which apply only after you accept the trust dialog for that folder. An evaluation order then determines which rule decides.